**Create a Vault endpoint**

Create a Vault is the Claude API endpoint that makes a new vault in the Managed Agents beta. Its method is `POST` and its path is `/v1/vaults`. The response is a `BetaManagedAgentsVault` object describing the vault, which is a store of credentials for agents to use during sessions. The request body takes a required `display_name` and an optional `metadata` map.

```
POST /v1/vaults
```